**Q: First time with the Zoom Windows Meeting SDK here. What has to be in place before I even think about capturing video?**

Three things, according to the raw video capture guide in the Zoom plugin from Anthropic's knowledge-work-plugins repository. The app must initialize the SDK, authenticate with a JWT token, and join the meeting successfully. A successful join means the meeting status has reached `MEETING_STATUS_INMEETING`. The guide treats this as step 1 of its workflow, ahead of starting raw recording or raw streaming, and points to the plugin's Authentication Pattern document (`authentication-pattern.md`) for how to do the setup.